Suppose a Docker Compose deployment of self-hosted Claude Managed Agents needs `store.migrate_grant_to` set for an upgrade because migrations use a separate database role. The edit belongs in the new release's `compose.config.yaml`, and it's made before the old release is stopped. That follows the general rule for special upgrade cases: extra work happens with the old release still up, and setting changes go into the new release's files alone. Check the directions for your own case too, since some cases override this default.